**We're hiring and will run out of seats in Claude for Government soon. Who actually raises our seat count?**

It depends on whether your organization manages its own billing account. If it doesn't, you as an organization owner ask a tenant administrator to change how many seats the organization holds. If your organization does manage its own billing account, a Primary Owner makes the change using **Seats** on the **Billing** page. Don't confuse that with the **Seats** page in the organization admin area, which is read-only and only shows each seat tier's **Limit** and **Assigned** count. Once seats are added, only those **Unassigned** users (people with no seat) who are in a directory group mapped to a tier get seated automatically.